Manual technologies and processes used to signal prudent risk management at financial institutions, and today they produce operational bottlenecks that hold back growth and innovation. The same institutions are losing market share to digital-native competitors, face costly modernization of aging infrastructure, and serve customers who expect financial experiences that are personalized and delivered in real time. This account of the industry's pressures is the argument Anthropic makes in its financial services guide to building autonomous AI agents.